**A rise from 7.66 to 8.7**

An average grade climbed from 7.66 to 8.7 when a single line was placed after the question in a Python prompt template for Claude:

```python
prompt = f"""
Please answer the user's question:

{question}

Answer the question with ample detail
"""
```

The new line is "Answer the question with ample detail", and the gain suggests better performance over the three test questions. These are the results for prompt v1 and prompt v2 in the prompt eval example of the Claude Academy course on Claude with Amazon Bedrock.